# Questions and Answers: Flipsnack in the Claude Marketplace

**What does the Flipsnack connector let Claude do?**
It lets a user find, create, update, share and embed the flipbook collections in their Flipsnack account, and get analytics for them, all from Claude.

**What access does a user need?**
Admin access to a Flipsnack workspace is required, and the workspace has to be on a paid plan.

**Is a deleted collection lost?**
No. Deleting through the connector sends the collection to the Flipsnack trash, where it can be restored. Claude asks before deleting, because the operation is marked as destructive.

**Can a flipbook be placed on a website?**
The connector generates HTML embed code for a collection. Dimensions can be responsive or fixed, and the code can specify a starting page.

**How many tools does the connector have?**
There are 12. Six have names starting with `collection_get_`:

- `collection_get_collection`
- `collection_get_embed`
- `collection_get_list`
- `collection_get_permissions`
- `collection_get_reader_stats`
- `collection_get_stats`

Five more act on collections under other verbs:

- `collection_create`
- `collection_delete`
- `collection_send_email`
- `collection_set_permissions`
- `collection_update`

The twelfth, `user_get_stats`, is the only tool whose name does not begin with `collection_`.

**Where does a new collection come from?**
The connector builds it by importing a PDF, and the PDF must be at a public URL.